**Is `install_count` in Claude's plugin analytics the number of install events?**

No, it counts people. On a row returned by the Claude API's Get Plugin Usage endpoint (`/v1/organizations/analytics/plugins`), `install_count` is the number of distinct users who installed the plugin on the requested day. Its type is number or null, so your code should handle a null value.

If you request a date range with `starting_date` in place of a single `date`, the field covers the full window and is recomputed there as an exact distinct count. It is never produced by adding up the daily values, which means a user who installed the plugin on two different days inside the range appears once.